**Timeline of reporting and disclosure deadlines in Anthropic's clinical-trial-protocol skill**

Anthropic's clinical-trial-protocol skill, in the anthropics/healthcare repository, gives Claude time frames to write into a preliminary protocol. Each one counts from its own starting event.

**During the trial**
- *Within 24 hours:* Major protocol deviations are reported to the sponsor immediately.
- *Typically within 5-10 days:* Major deviations go to the institutional review board (IRB), per IRB requirements.
- *Routinely:* Minor deviations reach the sponsor with data transmission. All deviations are reported to the sponsor, and the site maintains a deviation log.
- *Annually:* All investigators and sub-investigators complete a financial disclosure form under 21 CFR Part 54 and submit it to the sponsor.

**At and after completion**
- *At study completion:* Investigators complete the disclosure form again. The sponsor maintains the records and submits them to FDA with the marketing application.
- *Within 1 year of the primary completion date:* Results are posted to ClinicalTrials.gov per 42 CFR Part 11, if applicable. The posting covers participant flow, baseline characteristics, primary and secondary outcome measures, and adverse events.
- *Within 12 months of study completion:* This is the target for the primary manuscript. Results are also presented at scientific meetings, orally or by poster, and secondary manuscripts report exploratory and subgroup analyses.

**After publication**
- *Typically 6-12 months after the primary manuscript is published:* Deidentified individual participant data (IPD) may become available to qualified researchers on reasonable request, for meta-analyses or secondary analyses. A researcher submits the request to the sponsor, specifies a research question and enters a data use agreement.

Generated protocols do not constitute FDA or IRB determination or approval.